# Symptom: the Idira SWA token file is gone after a VM reboots

**Setting.** A virtual machine calls the Claude API through Workload Identity Federation with an identity from Idira Secure Workload Access (SWA). This is a supported arrangement: federation works on VMs, bare-metal hosts and Kubernetes pods, as long as the SWA Agent runs on the workload's host. spiffe-helper fetches a JWT-SVID (the short-lived token carrying the workload's SPIFFE ID) from the agent, stores it in a file for the Anthropic SDK, and renews it ahead of expiry.

**Symptom.** After a restart, `/run/swa-agent/anthropic` no longer exists.

**Cause.** The directory is on tmpfs so that the token stays off disk, and a reboot clears tmpfs. A directory made by hand does not come back.

**Fix.** Make the system service that runs `spiffe-helper -config helper.conf` create the directory at each start. With systemd, add:

```text
RuntimeDirectory=swa-agent/anthropic
RuntimeDirectoryMode=0700
```

Run the service as the same user as the workload. Resist loosening permissions to get things moving, because every process that can read the token file can call the Claude API as this workload.

**Also confirm the configuration.** For VMs and bare metal it reads:

```text helper.conf
agent_address = "/run/swa-agent/api.sock"
cert_dir      = "/run/swa-agent/anthropic"
daemon_mode   = true

jwt_svids = [{
    jwt_audience       = "https://api.anthropic.com"
    jwt_svid_file_name = "token"
}]
```

A file copied from a cluster will carry `/tmp/swa-agent/public/api.sock` instead. That Kubernetes socket path is the only line that differs.

**Done when** the workload can read the `token` file in `cert_dir` after a reboot.